A site that shows other sellers' offers and sends customers elsewhere to purchase has no cart, payment, or order lifecycle of its own. When a shopping agent is scaffolded for it, those systems get marked absent, so both the cart and `checkout` drop out, and the deployment supplies the handoff as its own presentation extension. The `/scaffold-commerce-agent` command in anthropics/commerce-agents calls this posture a referral surface, in contrast to a marketplace with third-party listings and to the default posture, a single store.